A university research programmer signed in to Claude Code without an API key and works through the lab's LLM gateway, a proxy to the model provider. One morning he sees `User OAuth refresh failed (HTTP 404)`. His installed version is v2.1.358.

On Claude Code v2.1.358 and earlier, the request to renew that sign-in goes to the gateway. A gateway that only serves models has no way to renew it, so the refresh fails with a 404.

Updating to v2.1.359 or later fixes the problem, because those versions renew the sign-in at `platform.claude.com`. If his release channel doesn't offer that version yet, he can set a credential the gateway accepts, which overrides the sign-in.